Teachers using a lesson-planning product receive a finished, quality-checked unit plan from an agent, and often want to ask why week three covers fractions. The developer currently opens a fresh session and pastes in a summary of the earlier work.

That workaround is unnecessary in Claude Managed Agents (beta, header `managed-agents-2026-04-01`). The unit plan was produced as an outcome, a target result that a grader evaluates against a rubric. Once the final evaluation is over, the same session stays usable and keeps the history of that outcome.

From there the developer has two choices. The teacher's question can go in as a `user.message` event, continuing the session as a conversation. Or, if the teacher wants matching quizzes held to their own rubric, the app sends a new `user.define_outcome` event to start another outcome in that session.